# Case study: one tutoring agent, a store for every student

A tutoring product runs a single Claude Managed Agents configuration for all of its students. It uses memory stores (beta), which keep text documents from one session to the next, in two roles. "Algebra Course Guide" holds teaching conventions and is attached read-only to every session. Each student also has a writable store, such as "Student 4821: Progress". This combines two common reasons for multiple stores: shared reference material kept apart from read-write memory, and one store per end user. A third reason, differing lifecycles, lets the team archive a student's store on its own schedule.

The Python call, with `client`, `agent`, `environment` and both stores already created:

```python
session = client.beta.sessions.create(
    agent=agent.id,
    environment_id=environment.id,
    resources=[
        {
            "type": "memory_store",
            "memory_store_id": course_store.id,
            "access": "read_only",
        },
        {
            "type": "memory_store",
            "memory_store_id": student_store.id,
            "access": "read_write",
            "instructions": "Review past mistakes first. Record new ones at the end.",
        },
    ],
)
```

Two stores leave room to grow, since a session accepts a maximum of 8. Only the student entry carries `instructions`, an optional field of up to 4,096 characters that is presented to the agent with the store's `name` and `description` as guidance for this session. Student messages are untrusted input, so a prompt injection could still write to the student's store.

In the sandbox, each display name becomes a lowercase slug under `/mnt/memory/`, with one hyphen standing in for each non-alphanumeric run. The colon and space collapse together, giving `/mnt/memory/student-4821-progress/`. The team's code never computes this; it reads `mount_path` from the session's memory-store resource. On Amazon Bedrock no directory is mounted, and the agent uses service-run memory tools.